Ahmed runs Model Context Protocol (MCP) integrations in production at a large retailer and has served as a Maintainer for seven months. He asks how someone like him joins the small group that steers the protocol.

That group is the Core Maintainers. SEP-2148, the MCP Contributor Ladder (a Final process proposal created 2026-01-15), requires sustained contribution as a Maintainer or in similar roles over at least 6 months, demonstrated judgment on complex project-wide decisions, trust and respect across organizational boundaries, and deep commitment to MCP's long-term success. Passing 6 months guarantees nothing.

Appointment happens in one of two ways: nomination by a majority of Core Maintainers with approval by Lead Maintainers (the project's ultimate authority), or direct appointment by Lead Maintainers. When evaluating candidates, Core Maintainers should consider whether their composition represents the breadth of the ecosystem, including enterprise adopters deploying MCP in production.